**Q: Advisor tool, Anthropic-managed Google Cloud. Which Opus versions?**

Six are supported: Claude Opus 5.6, Claude Opus 5.5, Claude Opus 5, Claude Opus 4.8, Claude Opus 4.7 and Claude Opus 4.6. That list covers the advisor tool's Messages API beta on Claude Models on Google Cloud (Anthropic managed). The advisor tool is the feature in which a faster executor model consults a higher-intelligence advisor model partway through generation.

One condition affects the choice. Claude Opus 5.6 is a Covered Model, so it requires 30-day data retention unless your organization qualifies to use it with zero data retention, and this also holds when it is the advisor. Claude Opus 5.5 is not a Covered Model and can advise the same executors.